Noor generates a signed download link for a file in Cloud Storage and drops it into a Slack channel for Claude to summarize. The link opens in her browser, yet Claude is denied.

The channel has a Google Cloud connection from Claude Tag's federated agent access, and its **Allowed hosts** cover the link's host. On those hosts, Agent Proxy, which attaches the connection's credential to Claude's requests, adds the connection's token to a request for a signed URL. Google then checks the identity's access instead of the URL's signature (current behavior, may change).

The fix is to give the connected identity access to the object. Alternatively, if Claude doesn't need this connection for Cloud Storage, an admin can list only the other Google hosts on it and allow `storage.googleapis.com` without a credential, which lets Claude download signed URLs from that host.